**Approving pushes during a watch, or preventing them**

To be prompted about pushes while Claude tends your pull request in a Claude Code watch, use a permission rule that asks on `Bash(git *)` or `Bash(git push *)`. It holds even in auto mode, and the watch pauses until you respond to the prompt. That rule doesn't reliably cover `/ship`'s own commit and push, which can go ahead without asking. To keep those two steps in your own hands, at the cost of no `/ship` or `/steward` watch starting, use a deny rule such as `Bash(git push *)`.